During live sports matches, a commentary app must publish short write-ups quickly, and its developer will pay more for quicker replies. The app calls the Claude API and is moving from Claude Opus 5.5 to Claude Fable 5.2.

Fast mode fits, and it survives the move. Claude Fable 5.2 accepts `speed: "fast"` in Messages API requests on the Claude API, as Claude Opus 5.5 does. The price is $16 USD per million input tokens and $80 USD per million output tokens, against $8 and $40 for Claude Opus 5.5 in fast mode. A weekend with 2 million input and 500,000 output tokens would cost $72 instead of $36. Claude Mythos 5.2, available only to verified organizations, also supports fast mode in Messages API requests, and on the Claude API it costs the same as Claude Fable 5.2's fast mode.